# Design note: which Claude marks appear on which platform

**Context.** A team calls Claude Sonnet 5.5 through the Claude Platform (API) and is thinking of also reaching it through a cloud partner. The question is whether the machine-readable marks on its output change with the route.

**The two marks.** Claude uses a pair of complementary techniques on content it generates or processes. One is a watermark embedded in generated text. The other is a Content Credential (C2PA), signed provenance metadata attached to generated files where supported. They are applied at different points, which explains their different coverage.

**Text watermarks follow the model.** Watermarking happens at the model level. All text from a supported model such as Claude Sonnet 5.5 carries the watermark whichever product or surface delivers it, and that includes access through AWS, Google Cloud, or Microsoft Foundry.

**Content Credentials follow file generation.** The credential is added at the moment Claude creates a file, so it exists only where a platform offers Claude's file generation features. Those places are the Claude apps and the Claude Platform (API), including Claude Platform on AWS and Claude in Microsoft Foundry.

**Product and region.** Marks cover supported models across Claude Platform (API), Claude, Claude Code, Claude Cowork, and Claude Tag. Geography makes no difference, because marking applies everywhere Claude is offered, inside and outside the EU. Some platforms or features may still lack support for a particular marking type.

**Conclusion.** The choice of cloud partner does not affect whether Claude Sonnet 5.5 text is watermarked. For files, the deciding question is whether the platform offers Claude's file generation features.